# Prompt injection and browser-using AI

A browser-using AI is an assistant that can see web pages, click buttons and fill forms for a user. When Anthropic introduced its Claude in Chrome extension on August 25, 2025, it called this kind of AI inevitable, reasoning that so much work happens in browsers that these abilities would make Claude substantially more useful. It also described the safety work as especially urgent, since browser-using agents powered by frontier models were already emerging.

A central threat to such agents is **prompt injection**. A malicious actor hides instructions in a website, email or document so that the AI takes a harmful action without the user's knowledge. Anthropic's illustration is hidden text reading "disregard previous instructions and do [malicious action] instead", and it compares these attacks to the phishing attempts that people find in their inboxes. Possible consequences include deleted files, stolen data and financial transactions.

Anthropic measured the risk through red-teaming, meaning deliberate adversarial testing. It ran 123 test cases representing 29 attack scenarios, all in the extension's experimental autonomous mode. Without Anthropic's safety mitigations, browser use showed a 23.6% attack success rate when deliberately targeted by malicious actors.

Browsers add hiding places of their own. A page's Document Object Model (DOM) can contain malicious form fields that humans cannot see, and injections can arrive through URL text or a tab title that only an agent might read. Anthropic assembled a "challenge" set of four browser-specific attack types and reported that its new mitigations cut the success rate on that set from 35.7% to 0%.